Moving a workload from the Claude API to Amazon Bedrock means changing the model string, while moving it to Microsoft Foundry, Claude Platform on AWS, or either the Google managed or Anthropic managed version of Claude Models on Google Cloud leaves the string as it is. On Amazon Bedrock the value becomes `anthropic.claude-fable-5-1`, and on Amazon Bedrock (bedrock-runtime) it becomes `global.anthropic.claude-fable-5-1`. Everywhere else it stays `claude-fable-5-1`. All three strings refer to Claude Fable 5.1.